**Once the outreach is out, am I right that grow-pipeline points me toward something for handling the replies?**

You're right. After a run, the grow-pipeline skill in Anthropic's small-business plugin offers `speed-to-lead` as the natural next step, to catch the replies and new inbound that the outreach generates before they cool. It also mentions two nearby options: `/reactivate`, to win back customers already lost, and `growth-pulse`, to see whether the pipeline push shows up in the numbers. Claude is told to offer at most three next steps and to skip any offer you already declined in that session.